**Q: So once I give Claude my calculator tool, Claude runs my Python function for me? I'm a bit fuzzy on who executes what.**

Your application runs it. In the Claude Cookbook recipe "Using a calculator tool with Claude" (April 3, 2024, Python SDK), Claude only requests the call by returning a `tool_use` block containing a tool name and an input. The application then routes that request with a small dispatch function:

```python
def process_tool_call(tool_name, tool_input):
    if tool_name == "calculator":
        return calculate(tool_input["expression"])
```

The function looks at the tool name. When it is `calculator`, it passes the `expression` value to `calculate`, the recipe's own function that evaluates the arithmetic and returns a string. The application invokes it as `tool_result = process_tool_call(tool_name, tool_input)` and afterwards sends that result back to Claude.